**Q: I'm a grad student without admin rights on our shared server. Connecting it to Claude Science stops at a step that wants `sudo`. What is it trying to install, and what do I tell IT?**

The step installs bubblewrap, which sandboxes the code that Claude runs on the machine. When you connect a server, lab machine, or cluster to Claude Science (beta) as your own compute and you need `sudo` but don't have it, the terminal shows a line to run.

Send that exact line to the machine's admin and ask them to run it. After the admin has installed bubblewrap, go back to the server and run the **Add compute** command again.